# Questions and answers about `POST /v1/messages/count_tokens`

These answers cover the beta token counting endpoint of the Claude API.

**Which organization pays for a token count?**
None does, because counting tokens bills nobody. The `billing_policy` parameter says which organization is billed once the body is sent to `/v1/messages`. The counting endpoint lets it through so that the exact body can be measured, and does nothing else with it.

**Is a user profile needed?**
No user profile is required to count. The `anthropic-user-profile-id` header is optional, and so are the other three: `anthropic-workspace-id`, `anthropic-version` and `anthropic-beta`, which takes an array of beta names.

**What can go in the body?**
Besides `model` and `messages`, the endpoint takes a set of optional parameters. For prompts and tools there are `system`, `tools`, `tool_choice` and `mcp_servers`. For response behavior there are `thinking`, `speed` and `output_config`. For context handling there are `cache_control`, `compaction`, `context_management` and `resumption`. `billing_policy` is also optional.

**Can a paused turn's continuation be counted?**
Yes, by including `resumption`. The count includes the block that the resumption token represents, and the token is not consumed. The request has to match the paused request in the fields that this endpoint accepts.

**What does `cache_control` do at the top level of the body?**
It applies a cache_control marker automatically, and the marker lands on the last cacheable block in the request.